Managing who collaborates on a Zoom whiteboard from Claude is covered by four tools. New people are added with `add_collaborators_for_a_whiteboard`, the board's collaborators are retrieved with `get_collaborators_of_a_whiteboard`, a collaborator is changed with `update_a_whiteboard_collaborator`, and one is removed with `delete_a_whiteboard_collaborator`. These four collaborator tools are part of Zoom Whiteboard for Claude, listed as a plugin in the Claude marketplace.